**My request builder always adds `temperature`, and I like starting the assistant's reply for it. Can I keep both habits on Claude Opus 5.6?**

Both have to go. Messages API requests to Claude Opus 5.6 must leave out the three sampling parameters: `temperature`, `top_p`, and `top_k`. They also can't use prefill, which means ending `messages` (`Messages` in C# and Go) with an assistant turn that you've already begun writing. Violating either rule can return a 400 error, regardless of the model you're migrating from.

This Python request satisfies both rules, since it has no sampling parameters and its last message comes from the user:

```python
client.messages.create(
    model="claude-opus-5-6",
    max_tokens=4096,
    messages=[{"role": "user", "content": "..."}],
)
```